**Q: The smallest Claude model looks so cheap that I'm tempted to run my whole multi-step agent on it. Good idea?**

Long agentic loops are the wrong fit for it. The smallest Claude model suits high-volume work with checkable outputs, where you can verify the results.

The measured tradeoff is steep on both sides. In Anthropic's runs, the smallest model answered knowledge questions at a fraction of the cost per question of the model one tier below Claude Fable 5.1, but its accuracy was markedly lower. On the Claude API a failed attempt still bills its tokens, and then you pay for the retry and for whatever the failure costs downstream. Judge it on cost per completed task.